A graduate student on Claude's Free plan wants to send a reading summary to a study partner at another university. He wonders whether passing a document around by link is something only paying subscribers can do.

It is open to him. According to Anthropic's Claude changelog entry dated Dec 14, 2026, sharing Claude Docs with Anyone with the link is available on the Free, Pro, Max, and Ultra plans. Team and Enterprise plans have it too, with a condition: it is available on eligible Team and Enterprise plans, and there the organization's Owners decide whether people may use it.

On his Free plan, the student opens the Claude Doc, clicks Share, and chooses Anyone with the link. His study partner can only view the doc from that link.